Scope and Find are the first two steps of `/claude-api preserved-thinking-migration`, a `claude-api` skill subcommand in Claude Code. Scope checks whether your integration is affected, then sends three test requests to confirm that the Claude API reports a deliberate edit. Find captures a few of your own multi-turn sessions, diffs consecutive requests, and lists each place your code edits the prefix. The prefix is the `system` prompt, `tools`, and messages before a `thinking` block, which must stay unchanged for the block to remain valid.